**About to delete the `files-api-2025-04-14` header line from our Claude integration. What should my tests cover before I merge?**

Three areas of the Files API change. First, listing: responses become `{ data, next_page }`, and you pass `next_page` back as the `page` query parameter, request up to 100 `ids[]`, or use the SDK auto-pagination helpers. Sending `before_id` or `after_id` returns a 400 error, although requests carrying `anthropic-beta: managed-agents-2026-04-01` still accept them on `GET /v1/files`. Second, file objects: `expires_at` is always present and is `null` when the file has no expiration. Third, uploads: `Content-Type` on the file part becomes optional, and the type is detected when you omit it.